Between two client calls, a paralegal named Joanne tries to add a community skill for tracking matter tasks. She expects a tidy three-line description and is surprised to see the skill's entire text on screen.

This is deliberate behavior in the Legal Builder Hub plugin, part of Anthropic's `claude-for-legal` repository. Its skill installer shows the full raw `SKILL.md`, the community skill's own text, before anything is written. It does not substitute an AI summary for that text.

The README gives the reasoning: "A summary is a convenience; a skill that does something dodgy has to do it in text the raw display will show." Joanne's part is to read the file as displayed before she accepts the install, since anything improper the skill does has to be written there.